The Zoom plugin's iOS Reference Map picks out four notable API surface areas of the Zoom Meeting SDK for iOS. The first is the set of `MobileRTCMeetingService` category extensions. The second is a protocol-heavy delegate architecture. Audio/video/share/raw-data helpers come third, and BO/webinar/AI companion interfaces come fourth. The Zoom plugin is a partner-built Claude plugin in the anthropics/knowledge-work-plugins repository on GitHub.